`output_config.effort` is the Claude API setting that governs thinking depth on Claude Opus 5.6, Claude Sonnet 5.6 and Claude Opus 5.5. The alternatives fail on these models: a thinking budget (`budget_tokens`) returns a 400, and so does `thinking: { type: "disabled" }`. When a request from the Anthropic Ruby SDK leaves effort unset, the three models use `medium`. Claude Opus 5 has a different default, `high`.